**So the Canva connector can make a brand-new design from Claude, not only work with ones I already have?**

Correct. The Canva connector for Claude includes a tool named `generate-design` for generating new Canva designs. It is listed together with a second tool whose name refers to a design generation job, `get-design-generation-job`. These two are the last entries in the connector's list of 17 tools in the Claude marketplace. The listing's description mentions the capability as well, saying that users can "Browse, summarize, autofill, and even generate new Canva designs directly from Claude." Tools for existing designs, such as `search-designs` and `get-design`, are separate entries in the same list.